# Forum thread: "I changed `output_dtype` and my Voyage AI list got shorter"

**Question.** I embed text with Voyage AI for a Claude app. My vectors had 1024 numbers. After switching to `output_dtype="ubinary"` I get lists of 128 integers. I did not ask for fewer dimensions. Did I lose 896 of them?

**Accepted answer.** No, all 1024 dimensions are still represented. The `binary` and `ubinary` types quantize every value down to one bit and then pack eight bits into each 8-bit integer. The returned list is therefore 1/8 of the real dimension, and 1024 / 8 is 128.

It helps to separate two Voyage AI parameters that both make embeddings smaller. `output_dtype` controls quantization, meaning lower precision per value, and works on supported models only. `output_dimension` is the one that removes dimensions, as in `output_dimension=256`, on models that support multiple output dimensions. You changed the first and left the second alone.

| `output_dtype` | Integer type returned | What each integer holds |
| --- | --- | --- |
| `int8` | signed, -128 to 127 | a 1-byte quantized value |
| `uint8` | unsigned, 0 to 255 | a 1-byte quantized value |
| `binary` | `int8` | eight packed bits |
| `ubinary` | `uint8` | eight packed bits |

Check which of these types your model supports before you rely on one.

**Follow-up.** If I request `output_dimension=256` and `binary` on a model that supports both, what length should I expect?

**Reply.** The embedding's dimension is then 256, so the list has 256 / 8 = 32 entries. They are `int8` integers, so negative numbers in the list are normal.